A backend engineer at a logistics company has spent a week on new route-pricing code and suspects he is too close to it to see its flaws. He wants an outside check that looks at the code differently than he does.

The CodeRabbit plugin for Claude Code is built for this, according to its listing in the Claude marketplace. The listing says that the plugin provides external validation using a specialized AI architecture and 40+ integrated static analyzers, which are tools that inspect code without running it. It describes the result as a different perspective that catches bugs, security vulnerabilities, logic errors and edge cases. With the CodeRabbit CLI installed and authenticated, as the plugin requires, the engineer gets that second opinion by running `/coderabbit:review` in Claude Code.